# Worked Example: Looking Into a Checkout Service With Grafana Assistant

This example follows one user through the capabilities that Anthropic's case study described for Grafana Assistant, the Claude-powered multi-agent assistant from Grafana Labs. At the time of the case study, its main models were Claude Sonnet 3.7 and Claude Haiku 3.

**Step 1: Start in the sidebar.** The assistant runs directly within the Grafana interface as a sidebar. Its help is contextual, and it draws on Grafana-specific best practices and knowledge of observability workflows as well as on Claude.

**Step 2: Ask in plain language.** The user types, "What's the request latency for my checkout service?" The assistant finds the relevant metrics on its own and constructs an appropriate query. It generates queries in the PromQL and LogQL query languages automatically, so the user does not have to write the syntax.

**Step 3: Prompt an investigation.** Suppose the user then asks about an issue with the service. The assistant navigates through logs and metrics, identifies errors and analyzes latency patterns. It returns a root cause analysis along with recommended actions.

**Step 4: Follow the reasoning.** A complex observability task is broken into logical steps, and the assistant shows its reasoning and its tool usage throughout, so the user can see what it did.

**Step 5: Use the other tools.** The assistant acts through specialized tools. Beyond querying metrics, these tools let it move between Grafana views, fix a problematic panel, and adjust visual elements such as color schemes across multiple panels simultaneously.